**Q: I reran the MongoDB Atlas fraud-review agent from the Claude Cookbook and queried the decisions, and earlier runs are mixed in. I expected a rerun to overwrite them.**

It doesn't overwrite them. In this Claude Managed Agents example, `transaction_decisions` and `audit_events` are append-only collections, so records from each run accumulate. Capture a timestamp before the run starts and filter on it when reading back. The two collections use different field names: `created_at` for decisions and `timestamp` for audit events. In Python with `pymongo`, where `db` is the database:

```python
run_start = datetime.now(UTC)
# ... run the session ...
decisions = list(db["transaction_decisions"].find({"created_at": {"$gte": run_start}}, {"_id": 0}))
audits = list(db["audit_events"].find({"timestamp": {"$gte": run_start}}, {"_id": 0}))
```